**Can I point the `ant` CLI at Claude Models on Google Cloud (Anthropic managed) for one command, without exporting anything?**

Yes, the CLI accepts the settings as flags:

* `--google-cloud-project` for the project ID
* `--google-cloud-workspace-id` for the workspace ID
* `--google-cloud-location` for the location (leave it at `global`)
* `--google-cloud-base-url` for the base URL

The CLI switches to Claude Models on Google Cloud (Anthropic managed) only when the project, workspace ID, or location is set. A base URL, the generic `GOOGLE_CLOUD_PROJECT` variable, or the two together won't trigger it, so include at least one of the first three flags. Update `ant` to the latest version too: a version without support for this offering ignores the `ANTHROPIC_GOOGLE_CLOUD_*` variables.